Support for more than one identity provider per company is generally available in Claude's centralized management. It applies to two kinds of parent organization, the level that sits above a company's individual organizations and manages their single sign-on: parents that have a Claude Enterprise organization, and parents that have only Claude Console organizations.